**Data exports and Agent Proxy records**

Your organization's data export can omit two kinds of record tied to the self-hosted Agent Proxy for Claude Code: Agent Proxy key details and network events. Network events are what Anthropic can keep, on a best-effort basis, for requests through the proxy in Claude Tag sessions. The omission can also occur if your organization used the proxy earlier and now uses customer-managed encryption keys (CMEK).